**Users can connect an MCP server halfway through a session. How do I expose its tools to Claude at that point?**

On Claude API models with preserved thinking, such as Claude Fable 5.2, earlier `thinking` blocks are checked against the tools and history behind them, so late tools need a specific route. Keep the tool out of `tools` until it is available. On that turn, do two things:

1. Append its definition to `tools` with `defer_loading: true`.
2. Announce it with a `tool_addition` block inside an appended `role: "system"` message, using the beta `mid-conversation-tool-changes-2026-07-01`.

The same route serves a plugin that connects later or a permission granted mid-session. It also suits a large catalogue the model will mostly never use, where tools not yet enabled stay out of the array until their turn comes.